Screenshot capture in quick entry, the Claude Desktop feature on Mac that opens Claude from any app, attaches a selected part of the screen to a message. Double-tap Option (the default shortcut, once enabled), and a "Drag to take a screenshot" prompt appears by the cursor. Click and drag over the area to capture, and the screenshot is attached to the message to Claude. This needs macOS 12 or later and the Screen recording permission.